`claude-sonnet-5-5`, `claude-sonnet-5-6`, `claude-opus-5-5`, `claude-opus-5-6`, `claude-fable-5`, `claude-fable-5-1`, `claude-fable-5-2`, `claude-mythos-5-1` and `claude-mythos-5-2` have one capability in common. On each of them, a Messages API request can set `thinking.display` to `"updates"`, with the `thinking-display-updates-2026-08-18` beta, to receive the text of the notes that Claude writes for the user between tool calls. This list is the set of supported models for progress updates, which are in beta.